An application that wants separate log lines for a bad request, an invalid key, rate limiting and any other Claude API failure needs four branches. In TypeScript with `@anthropic-ai/sdk`, these form an `instanceof` chain inside `catch`, ending in the general `Anthropic.APIError`.

```typescript
import Anthropic from "@anthropic-ai/sdk";

const client = new Anthropic();

try {
  const response = await client.messages.create({
    model: "claude-opus-5-6",
    max_tokens: 16000,
    messages: [{ role: "user", content: "What is the capital of France?" }],
  });
} catch (error) {
  if (error instanceof Anthropic.BadRequestError) {
    console.error("Bad request:", error.message);
  } else if (error instanceof Anthropic.AuthenticationError) {
    console.error("Invalid API key");
  } else if (error instanceof Anthropic.RateLimitError) {
    console.error("Rate limited - retry later");
  } else if (error instanceof Anthropic.APIError) {
    console.error(`API error ${error.status}:`, error.message);
  }
}
```